An identity provider, in Workload Identity Federation (WIF) for the Claude API, is a service that issues a workload a signed token saying what the workload is. Many platforms call these tokens OIDC tokens. GitHub Actions, AWS, Google Cloud, and Kubernetes all issue them. WIF can't work without such a provider. The setup itself happens in the Claude Console, where an organization admin configures WIF.